**Q: I figured I could upgrade the Anthropic Python SDK and leave my telemetry destination calls under `beta` to keep the old field names. Right?**

That won't work. In upgraded SDK and CLI versions, the telemetry destination methods under `beta` still exist, but they no longer send the `anthropic-beta: telemetry-destinations-2026-08-11` header. They therefore return only the new names, such as `delivery_health.traces.last_error`.

The migration path for these destinations, which are the endpoints that receive the Claude API's OpenTelemetry spans, is to upgrade and move the calls out of `beta`. With admin credentials, a Python call looks like this:

```python
client = anthropic.Anthropic()

destination = client.organization.telemetry_destinations.create(
    endpoint_url="https://gateway.example.com/otlp",
    headers={"authorization": "Bearer YOUR_OBSERVABILITY_API_KEY"},
    traces={"content_mode": "metadata_only"},
    workspaces={"type": "all"},
)
```

Update any code that reads the old field names during the same upgrade.